**Q: Do we need a CPT license of our own to use the Claude for Healthcare fraud-detection skill? I believe we do.**

You do. Use of CPT in the tool requires a valid CPT license from the American Medical Association (AMA), and the skill's README notes that payers processing claims typically hold one. CPT codes and descriptions are AMA copyright, and CPT is a registered trademark of the AMA. The NCCI, PFS and MCD datasets that the skill ingests carry the AMA's standard license notice, visible in the header of any fetched NCCI file.

The tool does not redistribute CPT content. It reads the files that you fetch under your own license.